**The text editor tool after a move to Claude Haiku 5.5**

The text editor tool has one target version for Claude API code migrating from Claude Haiku 3.5 or Claude Haiku 3 to Claude Haiku 5.5. Two identifiers describe it:

```text
tool version: text_editor_20250728
tool name:    str_replace_based_edit_tool
```

Its command set doesn't include `undo_edit`, so any logic built around that command has to be revisited during the migration. Applications that don't use the text editor tool can skip this step.